`iam:PassRole` is the permission that developers need in order to use a Bedrock service role with Claude in Amazon Bedrock (`bedrock-mantle`). An AWS administrator provisions the role, then grants that permission on the service role's ARN. When a developer calls the API, Bedrock assumes the role on their behalf. This path, used with AWS-managed keys, is the recommended one, and it provides the most secure, long-lived access.